`docker compose` should not be run in the terminal where your client is pointed at a self-hosted Claude Managed Agents server. Doing so would pass the client's variables to the server. During a database restore on Docker Compose, open a second terminal for the client and correct the restored records there. Compose commands stay in the first terminal, including the later `docker compose up --build -d` that starts the rest of the stack.